# How to Put a Claude Managed Agent on a Schedule with `ant apply`

A deployment is the Claude Managed Agents resource that starts sessions on a schedule. It belongs to setup, alongside the agent and environment, and the `ant` CLI can create all three together.

1. **Write `deployments/<name>.md`.** The file refers to its agent and environment by path. Its frontmatter holds `schedule`, `async_tools` and the remainder of the create body. The Markdown body is turned into the `user.message` that kicks off each run. An Outcome kickoff works differently: place `initial_events` in the frontmatter and keep the body empty. Never supply both.

2. **Handle a reused environment by ID.** If the sandbox already exists, set the deployment's `environment_id` to its `env_...` ID. Creating an environment file for it would yield a second environment.

3. **List each file explicitly.** With a new environment, the command looks like this:

   ```sh
   ant apply agents/digest.md environments/digest.yaml deployments/digest.md
   ```

   Avoid `.` or a directory, since the walk would also create unrelated files that look like resources, such as a Claude Code plugin's `agents/*.md` and `skills/*/SKILL.md`.

4. **Account for the missing terminal.** Run from a coding agent's shell, the command shows its plan and stops. It takes `--yes`, added after the user approves, to apply.

5. **Fire it by hand.** `POST /v1/deployments/{id}/run` triggers the deployment immediately and serves as the smoke test. Read `session_id` from the newest `deployment_runs` entry, use it to build the Console URL, and retrieve artifacts with `files.list(scope_id=session_id)`.

No session loop is needed in the application, because the deployment leaves no per-run kickoff to send.